**Workflow of the finance plugin's journal-entry skill**

The `journal-entry` skill, in the finance plugin of Anthropic's anthropics/knowledge-work-plugins repository, lays out its work in five numbered steps. It begins with "Gather Source Data" and moves on to "Calculate the Entry" and "Generate the Journal Entry". The fourth step is "Review Checklist", run before the entry is finalized, and the fifth is "Output".